After a detour into adding a column or building a chart, a spreadsheet reviewer may only half remember the remaining problems: "Let's go back to the issues you identified—a missing journal entry and one other I think?" That loose reference is sufficient, because Claude in Excel remembers what it flagged earlier in the same conversation, with no fresh explanation or second read of the model required.